**No sign-in** is one of the choices for how people connect when you add a custom connector in Claude, meaning a remote Model Context Protocol (MCP) server added by URL instead of from the Connectors Directory. With this option, anyone who has access to the server URL can use the connector. It appears in the **Add custom connector** dialog alongside other choices such as OAuth.